Re-enabling a disabled Claude API key from the command line needs no JSON payload, because the key's ID travels in the URL:

```bash
curl https://api.anthropic.com/v1/organizations/api_keys/$API_KEY_ID/enable \
    -X POST \
    -H 'Content-Length: 0' \
    -H 'anthropic-version: 2026-10-21' \
    -H "Authorization: Bearer $ANTHROPIC_API_KEY"
```

`Content-Length: 0` matches the empty body, and `$ANTHROPIC_API_KEY` supplies the bearer credential. The command calls the beta organization API's Enable API Key endpoint, which cannot restore archived or expired keys; a disabled Admin API key is turned on only in the Console.